**Worked Example: Reviewing Follow-Ups with the Salesflare Connector for Claude**

Suppose a salesperson keeps deals in Salesflare, a CRM (customer relationship management system), and has connected it to Claude through the Salesflare connector. A follow-up review could run in four steps.

1. **Find the deals.** The salesperson asks Claude which deals need follow-up. Identifying such deals is one of the connector's stated uses, and its listing tools include `list_opportunities`, `list_pipelines` and `list_tasks`.
2. **Gather background.** For one deal, the salesperson asks for a summary of the relationship history. The connector can look up accounts, contacts, notes, meetings and customer interactions as well as opportunities and tasks. Its tools include `list_accounts`, `list_contacts`, `list_tags`, `list_users` and `get_account_feed`.
3. **Prepare the outreach.** Next comes a request for help with a message based on real CRM context. The Claude marketplace listing claims that this context lets sales teams work faster while staying grounded in their actual Salesflare data.
4. **Record the result.** The salesperson asks Claude to add a follow-up task and revise the deal. The connector can create or update CRM records, and `create_task` and `update_opportunity` are among its tools.

Every step is subject to one condition. The connector reads and writes CRM data according to the permissions of the connected Salesflare user, which applies to the lookups in the first steps and to the changes in the last.